**Code explanations, completion accuracy and edge-case tests**

Tricky edge cases hidden deep in code were covered when Claude generated tests during one customer's model evaluation, an area where Anthropic's case study says it excelled. Explanation quality and code completion accuracy also impressed the evaluating team, according to the customer's VP of Ecosystem, Brandon Jung. The model he named was Claude 3.5 Sonnet, and the team belonged to the AI coding assistant Tabnine.